**Tools in the Glean connector**

The Glean connector for Claude, listed in the Claude marketplace, provides eight tools:

- `search`
- `code_search`
- `employee_search`
- `chat`
- `gmail_search`
- `outlook_search`
- `meeting_lookup`
- `read_document`

Five of the names are or end in `search`. The remaining three are `chat`, `meeting_lookup` and `read_document`. Glean offers the connector through its Remote MCP server, with the stated aim of bringing enterprise context to Claude.